# Decision guide: shrinking, hiding or lightening the simulator pane

Claude Code Desktop's iOS Simulator pane (public beta on macOS) streams a simulated iPhone or iPad next to your conversation. Several controls affect how much screen or Mac capacity it takes, and each leaves the device in a different state.

**You want more room but still want to watch.** Minimize the pane. The device stays in view at a small size, and Claude can keep using it.

**You want the pane out of sight while Claude continues.** Close it, from either its full-size or minimized form. The device remains attached and running, and Claude can still use it, unless it goes unused long enough to shut down. Reopen the pane to see it again.

**You want to stop streaming this device.** Click the device's name at the top of the pane and select **Detach simulator**. The pane returns to its **Attach simulator** state. Detaching doesn't shut the device down, though a simulator that Claude Code Desktop booted is shut down 10 minutes later.

**You want a different device on screen.** Click the device's name and pick another; the list gives each simulator's OS version and whether it's booted.

**The pane strains your Mac.** Check the pane's **View** menu for **Frame rate** and **Resolution**. If they are listed, lower either. They tune the video stream only, so the app's behavior is unaffected.

**You prefer complete iOS services to memory savings.** On Claude Desktop v19.28495.0 or later, the app can turn off unused services such as iCloud at boot. To have every service on in all simulators, turn off **Save simulator memory** under **Settings > Code** or **Settings > Claude Code**, whichever appears.